**Q: Doesn't the lead agent become a bottleneck in a Claude Managed Agents dynamic workflow, relaying every result from one agent to the next?**

It doesn't relay them. In a dynamic workflow, part of the multiagent orchestration beta, Claude writes a program that orchestrates the agents, and that program passes context and results between them without Claude's direct involvement. Since the main session thread isn't carrying those handoffs, it stays free for two things: talking with the user, and checking in on running workflows to report progress. It can check on a single workflow or on several at once. Subagents differ on this point, because there the agent reads each report itself and determines the next step.